**The report-builder chat summary format**

The report-builder skill in Anthropic's small-business plugin defines a fixed chat summary. It begins with a heading, one sentence giving the single most important thing the report says, and bolded metrics that each carry a value and a delta (the change versus a comparison). Findings, decisions and a list of workbook tabs follow.

```
## <Report name> — <period>

<One sentence: the single most important thing this report says.>

**<Metric 1>** — <value>, <delta versus comparison>
**<Metric 2>** — <value>, <delta versus comparison>
**<Metric 3>** — <value>, <delta versus comparison>

### What stands out

- <Finding, naming the specific record or group and the number>
- <Finding>
- <Finding>

### Worth a look

- <Anything that needs a decision, with the suggested next step>

<Workbook attached. Tabs: summary, one per metric group, raw data.>
```